**The Recording Pipeline Example in the Zoom Plugin**

Anthropic's knowledge-work-plugins repository on GitHub contains a Zoom plugin under `partner-built/zoom-plugin`. It is a Claude plugin for planning, building, and debugging Zoom integrations. Among the examples in its rest-api skill is one titled "Recording Pipeline (Webhook -> Download -> Store)". The goal of that example is to ingest Zoom cloud recordings automatically after meetings end.

The example describes the pipeline as four high-level steps:

1. Subscribe to recording-related webhooks.
2. When a webhook arrives, fetch the recording files via the recordings endpoints.
3. Download the files using authenticated requests.
4. Store the files in your own system and track their status.

A webhook is a notification that a service sends to your application when an event occurs. In this pipeline the webhook is the trigger. The example names `recording.completed` as one such recording-related event to subscribe to. Once it fires, the application turns to Zoom's recordings endpoints to get the recording files, and the download follows from there.

The pipeline finishes outside Zoom. Downloaded recordings go into storage that you operate, and the example offers S3 and GCS as possibilities without limiting the choice to those two. Alongside storing the files, this final step includes keeping track of status.